Three volunteers look after a Model Context Protocol (MCP) SDK in their evenings. They can't answer every report within two business days, but they want to show users the project is dependable.

Tier 2 (Commitment to Full Support) of the MCP SDK tier system fits an actively maintained SDK that is working toward full specification support. It requires:

- an 80% pass rate on the applicable required MCP conformance tests
- new protocol features within 6 months
- issue triage (labeling an issue and judging its validity) within a month
- critical bugs, meaning `P0` issues, resolved within two weeks
- at least one stable release
- basic documentation covering core features
- a published dependency update policy
- a published plan toward Tier 1, or an explanation for remaining Tier 2

If the team doesn't intend to go higher, the last item lets them publish their reasons instead of a plan.